**The `App` class in an MCP app widget**

`App` is the class from `@modelcontextprotocol/ext-apps` that a widget script uses to talk to the host. It appears in the `build-mcp-app` skill, part of the `mcp-server-dev` plugin in anthropics/claude-plugins-official. An MCP app is an MCP server that also serves interactive UI resources, which the host renders in an iframe inline in the chat. The skill describes the link that `App` provides as a persistent bidirectional connection. A widget stays alive for as long as the conversation is active, and during that time it receives new tool results and sends user actions.